**Scheduled tasks stopping on Windows after Claude Desktop restarts itself**

Scheduled tasks and other background work in Claude Desktop stop on a Windows device when the app closes for an automatic version switch and Windows doesn't open it afterward. They stay stopped until a person opens the app. The switch goes to the newest version on the device, and it applies to `.msix` installs in third-party (3P) deployments where `disableAutoUpdates` has stopped automatic updates. It happens only when an administrator has turned on the automatic restart, which is off by default, by setting `installedUpdateEnforcementEnabled` to `true`.